**Q: We wrote our DCF valuation method as a custom Agent Skill, but the deliverable has to be an Excel workbook. Must we teach our Skill spreadsheets too?**

A: List Anthropic's Excel Skill, `xlsx`, beside yours in the same Messages API request. Pre-built and custom Skills share one `container` structure, and each entry's `type` says which kind it is. In the Python SDK:

```python
response = client.messages.create(
    model="claude-opus-5-6",
    max_tokens=4096,
    container={
        "skills": [
            {"type": "anthropic", "skill_id": "xlsx", "version": "latest"},
            {"type": "custom", "skill_id": dcf_skill_id, "version": "latest"},
        ]
    },
    messages=[
        {
            "role": "user",
            "content": "Build a DCF valuation model for a SaaS company",
        }
    ],
    tools=[{"type": "code_execution_20250825", "name": "code_execution"}],
)
```

The variable `dcf_skill_id` holds the `skill_01...` ID that the Claude API returned when you created your Skill. Both kinds of Skill require the code execution tool. For production, replace `"latest"` with specific versions.